Admin and developer are the two Claude Console organization roles that matter for OpenTelemetry destinations, the configurations that send Claude API spans to an observability platform. An admin can add destinations and change them. A developer can view them. For organizations on Claude Platform on AWS, the way into the Console is to sign in through the AWS Console.